Two administrators at a logistics group each look after a different Claude organization. One of them, Malik, suspects that his security results look worse because his organization is being held to a tougher yardstick than his colleague's.

The Compliance API's security posture endpoint, `GET /v1/compliance/organizations/{organization_id}/security_posture`, settles the question. Its recommended values are those of the standard profile, and every organization is rated under that profile. Malik can fetch both organizations, provided the API key can read them, and line up controls by `id`, which is the same for every organization.

The recommended value appears in each control's `desired_state`. It is display text whose wording can change, it can contain values such as the organization's ID, and it is null when there is none for that organization. A control can also be absent from one list, and a missing control is not a pass.